Museums that use an archive-cataloguing tool already pay for interactive questions through their own Claude organizations. The developer now plans an overnight job that describes thousands of items in bulk and wants the museums to pay for that too.

Linked billing, a beta feature of Claude Platform OAuth, can bill a customer only on certain Claude API endpoints:

| Endpoint | Can bill a customer |
| --- | --- |
| Messages API (`/v1/messages`) | Yes, except with billable code execution |
| OpenAI SDK compatibility (`/v1/chat/completions`) | Yes |
| Message Batches | No |
| Claude Managed Agents | No |

If the overnight job uses Message Batches, the developer pays: its requests set `bill_to` to `self` or omit `billing_policy`. To have a museum pay, the job has to use one of the two endpoints that can bill a customer. A developer who wants another endpoint supported can ask Anthropic support.